**"Share with organization" skills and the Publishing setting**

"Share with organization" is an older Claude setting under which users shared skills with everyone in their organization. While Publishing is off, those organization-wide shares are hidden from all users except their authors. Switching Publishing to "Requires review" or "Open" makes them visible to everyone again, without going through review. A skill that failed a security scan stays blocked.